**The Console shows "Failed last check" next to our storage destination. Which API field is behind that, and is the opposite value trustworthy?**

It comes from `status.healthy` on the External Storage, Anthropic's Admin API record of your Enterprise Frontier Safeguards (EFS, in beta) customer-owned bucket. For buckets whose status is `available` or `active`, the field reports whether the bucket passed its latest check, and `false` appears as **Failed last check** in the Claude Console.

A `true` value is weaker than it looks. `healthy` can remain `true` after the bucket has stopped working, so it shouldn't be your proof that writes succeed. Watch instead for new objects under `slab/`, the folder where Sealed Safety Data arrives.